`client.files.download()` is the Python, TypeScript and Ruby SDK method for retrieving a file that Claude's code execution tool created in the Files API. It corresponds to the endpoint `GET /v1/files/{file_id}/content`. The other clients spell the operation differently:

| Client | Call |
| --- | --- |
| CLI | `ant files download` |
| C#, Go | `client.Files.Download()` |
| Java, Rust | `client.files().download()` |
| PHP | `$client->files->download()` |

Files created this way persist in the Files API until you delete them.